**`api_key_ids[]`**

`api_key_ids[]` limits `GET /v1/organizations/analytics/usage`, the Claude API's beta token usage endpoint, to usage authenticated by specific API keys. It takes tagged key IDs (`apikey_...`) and matches whichever identity the usage is attributed to. An empty entry, `api_key_ids[]=`, also matches usage that no API key authenticated. With `group_by[]=api_key_id` the results are broken out per key, and usage without a key has a null `api_key_id`.

```
api_key_ids[]=apikey_...&api_key_ids[]=&group_by[]=api_key_id
```